**Did Anthropic write the code of conduct for claude-code-action from scratch, or is it borrowed from somewhere?**

It is adapted from an existing text. The CODE_OF_CONDUCT.md file in Anthropic's GitHub repository anthropics/claude-code-action is based on the Contributor Covenant, version 2.0, which is published at https://www.contributor-covenant.org/version/2/0/code_of_conduct.html. One part has a second origin: the Community Impact Guidelines, which community leaders follow to decide the consequences of a violation, were inspired by Mozilla's code of conduct enforcement ladder (https://github.com/mozilla/diversity). The file also points readers to the Contributor Covenant's FAQ at https://www.contributor-covenant.org/faq and to translations at https://www.contributor-covenant.org/translations.